The `/claim-chart` skill in the `litigation-legal` plugin of Anthropic's claude-for-legal repository says that its output is a prima facie draft for attorney review. It names two standards of proof that the chart does not meet: the clear-and-convincing burden for patent invalidity, and the preponderance standard at trial.